**Google Analytics Skills – Automations.app: An Overview**

Google Analytics Skills – Automations.app is a plugin offered in the Claude marketplace. Its maker is Automations.app, and it bundles 12 skills for GA4, the short name for Google Analytics 4. Between them, the skills cover traffic and attribution, key events, funnels, ecommerce, tagging audits, report QA (quality assurance), the Data API and BigQuery reconciliation.

The marketplace files the plugin under three categories: Data, APIs and Databases. Its developer tier is Verified, a label given to plugins from developers whose identity Anthropic has verified.

Two of the skills show the kind of analysis the plugin supports. The first, `ga4-attribution-comparison`, belongs to the traffic and attribution area. It explains how four views differ from one another: GA4 event attribution, session acquisition, first-touch acquisition and Ads reporting. The skill's stated purpose is to reconcile credit among these views, and it is not meant to equate platform conversions.

The second, `ga4-ecommerce-reporting`, belongs to the ecommerce area. Working from aggregate data, it analyzes four subjects in GA4: purchases, checkout, products and revenue. It has three intended uses, which are reviews of ecommerce KPIs (key performance indicators), reconciliation, and instrumentation QA.

Reconciliation appears in the purpose of both skills, though the material differs. In the attribution skill the thing being reconciled is credit, while the ecommerce skill works with figures on purchases, checkout, products and revenue.